**The Cresta team's four practices for building agents**

Cresta built Conductor, an agent that helps developers build and improve customer experience agents, on the Claude Agent SDK. From that work the Cresta team drew four best practices, published by Anthropic on October 5, 2026: dogfood your products, focus on your unique advantages, decide what parts of your agent need to be deterministic, and recognize that getting to production is the easy part.

The first practice concerns when a tool is ready. Dogfooding means using your own product yourself. Conductor ran inside Cresta before anyone outside used it, and it became a product only after its results were on par with the work of an engineer who has deep AI expertise.

The second concerns where engineering effort goes: toward what the company alone can contribute.

The third is about determinism, meaning behavior fixed by explicit business rules and controlled tool use. The team's advice is to harden the enterprise-critical workflows that can never go wrong and to keep everything else flexible. Without that balance, the team warns, you will not end up with the interactive agentic experience you want.

The fourth is about how effort is distributed. By the Cresta team's estimate, the initial build accounts for only about 20% of the work. Testing, optimization, and continuous improvement after that build make up the other 80%. The team concludes that tooling should be designed around the iteration loop rather than around the launch.